**Q: Base URL for Zoom Quality Management calls? And where's the spec?**

According to quality-management.md, a reference file in the Zoom plugin of Anthropic's knowledge-work-plugins repository, requests to the Zoom Quality Management API go to the base URL `https://api.zoom.us/v2`. The canonical OpenAPI JSON that the file points to is at https://developers.zoom.us/api-hub/quality-management/methods/endpoints.json. Endpoint paths are appended to the base URL, so the call that lists interactions looks like this:

```
GET https://api.zoom.us/v2/qm/interactions
```

Authentication is not covered in quality-management.md itself; the file links to a neighboring reference, `authentication.md`, for those details.